With 420,000 team members in 50+ countries and a heritage of nearly 60 years, by its own account, one Global Premier firm on the Claude marketplace's Service partners page offers services covering strategy, technology, design, engineering and operations. It calls itself an AI-powered business and technology transformation partner, and its name is Capgemini.